Knowing that an application runs on Google Cloud isn't enough to tell which resumption rules apply, because two offerings exist there. If the work is about a request cutoff at 30 minutes, the platform is Claude Models on Google Cloud (Anthropic managed). If it is about how prompt caching is handled, who may use a token, what happens in batch prediction jobs, or the absence of message threads, the platform is Claude Models on Google Cloud (Google managed). Both offer Resumable Messages as a beta feature, identified by the header `resumption-2026-10-08`.